A team running a warehouse inventory forecaster is replacing its Claude API key with an Okta login. A reviewer points out that swapping one stored password for another gains little, and asks whether the job can authenticate to Okta without a shared secret.

It can. In Workload Identity Federation (WIF), the job is represented by an Okta service app, obtains a signed JWT from Okta, and exchanges it with Anthropic for a short-lived access token. For a keyless setup, set the service app's client authentication to **Public key / Private key**, the method named `private_key_jwt`, and register the workload's public JWK (its public key in JSON form). The job then sends Okta a client assertion JWT signed with the app's private key, and no shared secret is stored.

A client secret is the alternative when the environment can store one securely.